Sizing a way to cut Claude API spend takes two inputs. The first is the application's spend broken into components, measured where possible and estimated otherwise. The second is published evidence on how large the effect tends to be, including figures for the model in use. Lacking that evidence, a developer reports the potential saving only as a relative bucket. The place to fetch those per-model numbers from is Anthropic's Cost Optimization page.